A study operations lead at a drug sponsor uses Medidata software daily and has started working in Claude. She has two recurring needs: looking up how Medidata's products work, and deciding which hospitals and clinics should host an upcoming trial. She wonders whether one add-on covers both.

The Claude marketplace on claude.com lists a Medidata plugin, and its listing describes tools for both jobs. Medidata's MCP provides two sets of tools, Platform Help and Predictive Site Ranking. Platform Help queries Medidata's platform documentation for answers about its products. Predictive Site Ranking predicts which clinical trial sites align with enrollment goals during protocol planning, and it is described as enabling Intelligent Trials customers to do this.

To get the plugin, she opens https://claude.com/marketplace/plugins/medidata and selects "Add to Claude," which opens in a new tab.